Volunteers at a food bank have typed donor records into one Excel sheet for years. Gideon, the coordinator, finds stray spaces around names, words in the amount column and the same donor entered twice. He needs a tidy file before the annual mailing.

Messy files like this are the subject of supersql-cleaning-files, a skill in the Supersql plugin on the Claude marketplace. According to the listing, the skill cleans messy CSV, Excel and Parquet files with DuckDB SQL, and it is meant for use when a person has such a file. The steps it lists are to read the file as text, find the bad values, cast (convert values to the proper type), trim, remove duplicates and save the result. For Gideon's sheet, finding bad values and casting apply to the amount column, trimming to the stray spaces, and duplicate removal to the repeated donors.